The Admin role in your organization is one of two prerequisites for testing and publishing a Linked billing app, part of the Claude Platform OAuth beta. The second prerequisite is the app itself, which must already be set up for Linked billing. Have both in place before adding test users or publishing.